Roughly 410 input tokens per request can be saved in a Claude computer use integration by disabling the `zoom` member, which is on by default:

```json
"configs": {"zoom": {"enabled": false}}
```

The saving comes out of an overhead of around 4,500 input tokens: about 4,520 on most supported models, about 4,590 on Claude Sonnet 5. Those tokens pay for the tool use system prompt and the member tool definitions that come with declaring `computer_toolset_20260801` with default members.